**Q: We put our own proxy between Claude Desktop on 3P and Microsoft Foundry, and it rejects requests it doesn't recognize. Some turns in the Claude tab now fail. Could the proxy be the cause?**

It could. In Claude Desktop 19.39161.1 or later, **Manual** mode sessions in the Claude tab ask the inference provider to review Claude's shell commands and the sub-agents that Claude starts. If your proxy refuses requests that ask for this review, turns in the Claude tab can fail. Configure the proxy to pass each request through unchanged. You can't work around the problem from the app, because no Claude Desktop setting turns the review off, and it applies even where `autoModeEnabled` is `false`.